A very large first message can run into Claude's context limit even for someone who has code execution enabled. The limit comes from the context window, which sets how much content Claude can process and remember at once in one chat. Cases like this are rare, and they are the exception to automatic context management, the feature that normally lets long conversations continue by summarizing earlier messages.